**Why does the Sentry autofix quickstart hand-roll its event loop? Isn't there a runner for that?**

There is. `SessionToolRunner` can take the place of the loop in `drive()`, the function that follows a Claude Managed Agents session's event stream. You call it like this:

```ts
client.beta.sessions.events.toolRunner(sessionId, {tools})
```

It reconnects dropped streams for you. The cost is visibility: the runner does not report `budget_reached` or `retries_exhausted` stops, and it does not report the agent's final message. Those gaps are the reason the quickstart, found in `anthropics/claude-quickstarts`, reads the stream itself and lists the runner as an optional extension for after the base loop works.